# Briefing: Dreams in Claude Managed Agents

**Status.** Dreams is a research preview. Using it requires access and the `dreaming-2026-04-21` header. These details follow the `cma-primitives.md` inventory in Anthropic's `launch-your-agent` repository, refreshed on 2026-09-21, which defers to the live public docs if they differ.

**Background.** A memory store is a workspace-scoped collection of text documents that survives across sessions, and it can hold at most 10,000 memories. Stores attach to sessions, and they can also be attached to a scheduled deployment, which starts sessions on a cron schedule. A deployment can optionally carry files, GitHub, vaults and a `budget` as well.

**What a dream does.** It is an asynchronous job with two inputs: one memory store and between 1 and 100 past session transcripts. Its output is a new, reorganized memory store in which duplicates are removed, stale entries are replaced and insights are surfaced. Running dreams is a way to keep a store below its 10,000-memory cap.

**Effect on existing data.** By default the input is never modified. The output store can be reviewed and, if it is not wanted, discarded.

**Supported models in the research preview.**

- `claude-opus-5`
- `claude-fable-5`
- `claude-opus-4-8`
- `claude-opus-4-7`
- `claude-sonnet-5`
- `claude-sonnet-4-6`

**Job statuses.** A dream is pending, running, completed, failed or canceled.

**Cost.** Billing is at standard token rates, and the `usage` field reports the totals.